# True or false: handling edge cases in the Security posture check

Each statement concerns the daily comparison of SIEM-stored Compliance API Activity Feed attestations with the Security posture endpoint's results. A placeholder is a record that stands in for what one source lacks.

**"An attestation that returns after its row 10 placeholder was resolved gets a new placeholder."**
False. Row 10 covers an attestation shown in the response with no matching stored activity. When it reappears, you reopen the placeholder you already had.

**"A control can be Look into on run 1 and Expected on run 2 with an identical response."**
True. With nothing stored and an `attestation` in `state` `review_due`, `oauth_conditional_access` fits row 10 on the first run, and its placeholder is stored at once without review. Run 2 compares that placeholder with the same response, lands on row 5 (Expected), and you act once on `review_due`.

**"A row 9 placeholder always resolves silently."**
False. Row 9 is a stored `accepted_risk` activity with a `null` `attestation` and a `status` of `passed`, `matches_profile`, or `exceeds_baseline`. If it resolves because the attestation shows as `failed_check_accepted_risk`, flag it once, since the risk has taken effect.

**"Repeated 404s from a formerly 200 organization go straight to Anthropic."**
False. First ask someone with access to the Security posture page whether it was turned off for the organization. Contact your Anthropic representative only if it was not. The organization may have been deleted, or your access, Security posture, or the endpoint may have ended for it. A person is needed once.

**"That organization should be dropped from future runs."**
False. Keep calling it. Whatever the cause, resolve its placeholders and unresolved mismatches with no review, and reopen them if a 200 returns.